A restaurant-finder app has Claude watch live waitlist pages, which update over sockets. Its Python driver filters requests with Playwright's `context.route`, and the developer asks what slips past.

For the browser toolset, in beta in the Claude Platform Python and TypeScript SDKs, such a hook misses three things: service-worker requests, WebSocket handshakes and redirect hops. Block service workers outright. Check the other two with a hook that sees them.

The driver's `is_allowed()` follows the example URL policy, which accepts only `http` and `https` URLs on listed hosts, plus `about:blank`. It refuses `ws://` and `wss://`, so convert the scheme first:

```python
def socket_allowed(url: str) -> bool:
    if url.startswith("wss://"):
        url = "https://" + url[len("wss://"):]
    elif url.startswith("ws://"):
        url = "http://" + url[len("ws://"):]
    return is_allowed(url)
```

TypeScript drivers make the same swap before calling `isAllowed()`.